Running week-ahead prep weekly means a new Week-of-<date> folder each time, while the preferred agenda format and prep preferences stay the same. To keep those attached across weeks in Claude Cowork, the user goes one level up from the dated folder and creates a project from the parent folder, such as `Planning`. This step is suggested for people who repeat the prep every week.